# When Work Is Finished in a Managed Agents Session with Workflow Runs

In Claude Managed Agents, a workflow is a program that an agent writes to run many agents and combine what they return. One execution of it is a workflow run, which the server carries out in the background using session threads. The feature is in beta (header `managed-agents-2026-04-01`) on the Claude API, Claude Platform on AWS, and Claude Models on Google Cloud (Anthropic managed).

Session status is an incomplete signal of progress. Expect the session to report `running` for as long as a run is running, including moments when no thread has anything in progress. It changes to `idle` with `requires_action` when no thread is working and some thread is waiting on your client.

Seeing `idle` therefore does not establish completion. Two conditions must both hold:

1. Each run whose creation you observed has produced `workflow_run.status_ended`.
2. Afterward, a `session.status_idle` event arrives whose `stop_reason` is `end_turn`, and it was not caused by a request of yours, such as an interrupt.

Paused runs show why the first condition exists. A paused run does not hold the session in `running`, so the session can be idle with the run still open. Reaching the budget is one case, where the stop reason is `budget_reached`. That work remains unfinished until the run ends.

The end of a run is not enough alone either. On reading a run's result, the agent can launch a new run, so the client has to look for open runs again before it reports completion.

Outcomes follow the same timing. When a session has a defined outcome, evaluation does not begin while any run is open, whether that run is running or idle. An evaluation can start from the turn in which the agent reads the run's result.